**Q: What took over from Haiku 4.5 in Claude chat?**

Claude Haiku 5.5. On October 29, 2026, it replaced Claude Haiku 4.5 in the model selector (the menu for choosing a model) on the Free, Pro, and Max plans. The replacement covered chat, Claude Cowork, and Claude Design, and it applied in Claude Desktop and Claude Mobile too.

People on those plans who had Haiku 4.5 as their selected model were switched to Haiku 5.5. The swap was limited to those three plans and those three products: Haiku 4.5 was left unaffected in Claude Code, on Team and Enterprise plans, and on Claude Platform (API).